**Describing the size and shape of nuclei with Claude**

To characterize the nuclei of a given cell type on H&E slides, a researcher using the Owkin connector in Claude has three averages available from Owkin's Pathology Explorer agent. The average nucleus area is reported as `mean_area_{cell_type}`. The average circularity of the nuclei appears as `mean_circularity_{cell_type}`, and their average perimeter as `mean_perimeter_{cell_type}`. Each of the six cell types the agent covers has this set of morphological features.